**Three common Confluence lookups written in CQL**

Listing a page's attachments in Confluence takes `type = attachment AND container = 12345`, where `12345` stands for the page's ID. Getting every descendant of that page is shorter: `ancestor = 12345`. For pages in the space with key `ENG` that carry the label "howto", the query is `type = page AND space = ENG AND label = "howto"`. All three are Confluence Query Language (CQL) examples given in the confluence plugin's API reference, part of Anthropic's claude-tag-plugins repository.